# Decision guide: should Allow Auto mode stay on with Bedrock Mantle?

This guide is for administrators of Claude Desktop on 3P (third-party inference) with Amazon Bedrock Mantle. In Auto mode, sessions ask the model provider to review Claude's actions so that risky ones are blocked, and each such request carries session details such as folder paths and a user name. Claude Code's built-in fallback check ends on February 16, 2027, at 18:00 UTC.

**Does the provider review actions for every model that your users need?** If it still doesn't when the fallback ends, turn off **Allow Auto mode** (`autoModeEnabled`). The Claude tab and the Code tab lose Auto mode once each user quits and reopens the app.

**Do you set `CLAUDE_CODE_AUTO_MODE_SERVER` to `0` to keep Code sessions from sending session details?** After the deadline, sessions request the provider's review despite that value. Turn off **Allow Auto mode** before the fallback ends.

**Will turning it off stop every review request?** No. From Claude Desktop 19.39161.1 on, Claude tab sessions in **Manual** mode ask the provider to review shell commands and the sub-agents that Claude starts, even with `autoModeEnabled` at `false`. Scheduled task runs and chats with advanced file analysis on are included. Each request of such a session describes the session to the provider, and no Claude Desktop setting disables this review.

**Is there an exception to the Manual mode review?** On the Claude 3 models (3.5 and 3.7 included), Claude Opus 4 and 4.1, and Claude Sonnet 4 and 4.5, the main conversation neither asks for it nor sends session details for it. There, the `builtinToolPolicy` configuration key decides on every command.